Shipment tracking on PayPal has a pair of listed tools for AI agents, one named for creating tracking and one for getting it: `create_shipment_tracking` and `get_shipment_tracking`. Both are found in the Claude marketplace listing for the PayPal MCP server. MCP means Model Context Protocol, and this server enables AI agents to interact with the PayPal platform.